**New to this. We don't want to use git or npm, we just have the plugin zipped up on a server. Can Claude Code install from that, and does the zip need a special layout?**

Yes, use an `archive` plugin source in the plugin's `marketplace.json` entry and set `url` to the zip's address.

```json
{
  "name": "formatter",
  "source": {
    "source": "archive",
    "url": "https://artifacts.example.com/formatter-2.0.0.zip"
  }
}
```

The `url` must use `https://`, and it can't point at a loopback, link-local, or cloud-metadata host. For the layout, Claude Code accepts the plugin root either at the top of the zip or one directory down, so a zip that wraps the plugin in a single folder works. The download is also subject to size, timeout, redirect, and extraction limits.